A sales enablement lead notices that reps often walk into meetings without materials because nobody remembered to request them. He asks whether a tool could have them ready unprompted. Mutiny, whose Claude-powered agents generate branded sales assets, described this as its next step in Anthropic's case study: proactive preparation, meaning that the right materials are generated before the rep even opens the app. CTO Nikhil Mathew tied the plan to reliable first-try output: "Being able to one-shot assets in your visual language is what opens up the next level of automation." He presented it as upcoming work. "The next piece is to actually create those for you automatically," he said, "so that they're just prepared for you when you need them."